Ines, a QA analyst, keeps test requests for her team's Claude API prompt scattered across chat messages and a spreadsheet. She needs one format that a Python script can load and loop through.

Claude Academy's "Building with the Claude API" course uses a simple structure for its evaluation dataset, the set of inputs fed into the prompt being tested. The dataset is an array of JSON objects. Each object has a `"task"` property that describes what Claude should accomplish. With one of the course's AWS tasks, it looks like this:

```json
[
  {
    "task": "Create a Python function to extract the AWS account ID from an ARN"
  }
]
```

Ines adds one object to the array for each request she has collected. During evaluation, each `"task"` value becomes an input to the prompt, and she analyzes the result of every run.